# Dashboards and notebooks in the Datadog REST API

Datadog exposes dashboards and notebooks as JSON documents under v1 paths. A dashboard holds widgets, and a notebook holds cells. The datadog-api skill in Anthropic's claude-tag-plugins repository documents both in its endpoint reference.

## Reading

`GET /api/v1/dashboard` returns only lightweight summaries, placed under `dashboards[]`. The full JSON, including `widgets[]` with their queries, comes from `GET /api/v1/dashboard/{id}`. The ID is a short alpha string such as `abc-def-ghi`, which is visible in the dashboard's URL and is not its title. Two further paths serve special cases: `GET /api/v1/dashboard/lists/manual` returns dashboard lists, and `GET /api/v1/dashboard/public/{token}` returns a shared (public) dashboard by its token.

Notebooks follow a similar split. `GET /api/v1/notebooks` lists them and takes the params `author_handle`, `query`, `is_template`, `type`, `count` and `start`, while `GET /api/v1/notebooks/{id}` returns one notebook with all its cells.

## Creating

The two creation bodies have different shapes. `POST /api/v1/dashboard` takes its fields at the top level, with `layout_type` set to `ordered` or `free`:

```
{"title","layout_type":"ordered"|"free","widgets":[...]}
```

`POST /api/v1/notebooks` nests its fields under `data` and `attributes`:

```
{"data":{"type":"notebooks","attributes":{"name","cells":[...],"time":{"live_span":"1h"}}}}
```

## Updating

Both resources share one caveat. `PUT /api/v1/dashboard/{id}` and `PUT /api/v1/notebooks/{id}` are full replacements, not partial updates. Editing a single widget or cell therefore takes three steps: GET the document, mutate it, and PUT the whole document back.